Hannah, the HR manager at a conservation nonprofit, has been drafting a change plan for Claude from a blank page. Her IT counterpart, meanwhile, wants to know which choices matter most before deploying on their Enterprise plan.

Two courses listed for the Foundation phase (technical setup and access) of the Claude for nonprofits admin guide match these needs. "Driving adoption at your organization" comes with change management templates that can be customized, so Hannah can adapt one instead of writing from nothing. "Deploying Claude Enterprise with confidence" covers the five decisions that shape a rollout, and it is meant for Enterprise plans, which fits her colleague's question.

A nonprofit that is not on Enterprise should note that plan condition on the second course. The Claude for nonprofits guide attaches no such condition to the adoption course.